**A colleague told me that models just ignore options they don't need, so our old prefill and sampling settings are harmless on Claude Sonnet 5.6. Right?**

Don't count on that. On Claude Sonnet 5.6 (`claude-sonnet-5-6`), prefill and sampling parameters are both among the settings that can return a 400 error, which means the request fails. Prefill is the practice of supplying the start of Claude's reply yourself, and sampling parameters are the request options that adjust how output tokens get picked.

The place to check your requests is the "Request requirements" section of the Claude Sonnet 5.6 migration guide: https://platform.claude.com/docs/en/models/sonnet-5-6/migration-guide#request-requirements. Forced tool use is covered there too. These three are examples of such settings, so compare everything your code sends against that section.